**Pushes to main authenticate to Claude fine, but our pull request runs get a 401 and the Console history says `match_subject_prefix`. What gives?**

The token's `sub` claim doesn't fit your federation rule, which is the most frequent GitHub Actions-side reason that a Workload Identity Federation exchange fails. `sub` describes the repository and trigger, and its last part changes with the event:

- Branch push: `repo:<owner>/<repo>:ref:refs/heads/<branch>`
- Pull request: `repo:<owner>/<repo>:pull_request`
- Environment-gated deployment: `repo:<owner>/<repo>:environment:<name>`

A rule whose `subject_prefix` is `repo:your-org/your-repo:ref:refs/heads/main` accepts the push to main, while a pull-request token ends in `pull_request` and is turned away. The authentication history entry in the Claude Console records that mismatch as `match_subject_prefix`. Compare the failing run's format with the rule's prefix, then decide whether you want that kind of run trusted.